The `reevaluation` GraphQL query lists reevaluations, meaning fair market value adjustments to inventory lots, in TRES Finance. The tres-cost-basis skill for Claude Code calls it with `limit`, `offset`, `assetClassId_In` and `ordering: "-timestamp"`. Each result includes `unitPrice`, `currency`, `isImpairment`, the asset class, and `appliedCostBasis`, which holds `totalCost`, `revaluedCostAdjustment` and `internalAccount`.

```graphql
query GetReevaluations($limit: Int, $offset: Int, $assetClassId_In: [ID]) {
  reevaluation(
    limit: $limit,
    offset: $offset,
    assetClassId_In: $assetClassId_In,
    ordering: "-timestamp"
  ) {
    totalCount
    results {
      id
      timestamp
      unitPrice
      currency
      isImpairment
      assetClass { id symbol }
      appliedCostBasis {
        id
        totalCost
        revaluedCostAdjustment
        internalAccount { id name }
      }
    }
  }
}
```